**Q: Nobody was ever explicitly added to our Default Workspace, so I figured it's the most private spot for Claude Files API uploads. Right?**

It's the reverse. The Default Workspace can be used by every service account in the organization and by every user whose organization role allows API access. They get it in addition to any workspace that you add them to. Because Files API files are accessible to any API key with access to their workspace, uploads in the Default Workspace are within reach of that whole group. For files that must stay separate, create a dedicated workspace, upload them there, and access them only with API keys scoped to that workspace.